To have an agent's deliverable graded and reworked by the harness in Claude Managed Agents, a developer needs statements that can be judged one at a time. Vague wording such as "a good report" should be replaced with something explicit, for example "a CSV with a numeric `price` column per SKU". The job description is enough material for a first draft of these statements, which can be adjusted afterwards. Together they form the rubric of an outcome, the kickoff used when a job yields one checkable thing.